Asked to cut repeated processing in a slide-deck builder on the Claude API, a new hire starts by debating which content block should carry the caching marker. Meanwhile the app stamps the time into its instructions, changes its function list per editing stage and runs outline summaries through a separately built request.

Prompt caching reuses a prompt only up to the first byte that differs, so `cache_control` breakpoints cannot rescue an opening that keeps changing. Three design decisions matter more than marker placement and get fixed first:

1. Keep the `system` prompt frozen and inject dynamic context later in `messages`.
2. Keep the tool set and the model unchanged for the whole conversation.
3. Make forks, meaning side calls for summarization, compaction or sub-agents, copy the parent's `system`, `tools` and `model` verbatim and append their own content at the end.

Breakpoint tuning comes after those three.